`/v1/compliance/activities` is the path that a Claude Models on Google Cloud (Anthropic managed) organization uses to read the Activity Feed of the Compliance API. It is appended to the base URL without the workspace, and requests carry Google Cloud credentials. Such an organization enables the Compliance API first and creates neither a Compliance Access Key nor an Admin API key.